**Q: I'm testing two prompts against each other on the Claude API and want a fair cost comparison. How do I keep the second run from getting a head start?**

Make every variant start cold. The Claude Cookbook cost optimization guide from August 2026 does this by prepending a per-call nonce, a value that is unique to each call, to the system prompt. In Python, it uses the current time in nanoseconds, with `MEMO_SYSTEM` as the shared system prompt:

```python
import time

def memo_system(suffix=""):
    """Per-call nonce so every variant starts cold; only the prompt differs"""
    return f"(output demo {time.time_ns()})\n\n" + MEMO_SYSTEM + suffix
```

Each request then passes `system=memo_system()` to `client.messages.create` in Anthropic's Python SDK. The nonce goes at the very start, ahead of the shared text, so the prompt under test is the only meaningful difference between the variants.